**Q: Claude Opus 5's answers are too long for our app. I dropped effort to `low` and they're still long. Why didn't that work?**

Effort is the wrong control for this. The effort parameter governs how much Claude Opus 5 thinks rather than how much it says. Lowering it can cut the volume of thinking without reliably shortening the response your users see.

The length you noticed is expected: Claude Opus 5's default user-facing responses run longer than those of prior Opus models. To change that, prompt for length explicitly. A short conciseness instruction is effective, such as one that begins:

```text
Keep responses focused, brief, and concise.
```